**Sandbox credential-masking options in Claude Code 2.1.224**

The sandbox credential-masking options added in Claude Code 2.1.224 fall into three groups. `extract` and `onExtractNoMatch` handle structured environment values. `decode: "jwt"`, used with `maskClaims`, gives JWT-aware masking. `awsPairs` and `sigv4` cover AWS SigV4 re-signing. Two conditions apply to all of them: they need `network.tlsTerminate`, and Claude Code honors them only when they come from user settings, managed settings or `--settings`.